**I read that `mcp_servers` is locked for a whole message thread. So a fresh credential forces me to start over, right?**

No, the credential is the one exception. For Messages API message threads (beta), `mcp_servers` is a fixed field, but each server's authorization token is excluded from that rule. You can send a different token on the next continue request without triggering `thread_fingerprint_mismatch`.

Everything else in `mcp_servers` must stay the same from the create request onward. Altering it produces a 400 `thread_fingerprint_mismatch` that names the field, and the remedy is a new create request with the full conversation. Since the API stores neither MCP server URLs nor tokens, include `mcp_servers`, with the current token, on every request that uses it.